Many small business owners run without any CRM, the kind of system that tracks contacts and deals, and advice to purchase HubSpot is the point where a CRM-maintenance skill would stop being useful to them. Anthropic's Small Business plugin handles this case by having Claude construct a CRM in a spreadsheet or Notion, then keep it up in exactly the same way it would keep up HubSpot. These instructions sit in the crm-autopilot skill's "Lightweight CRM" reference, published in the anthropics/knowledge-work-plugins repository on GitHub, which puts owners with no CRM at a large share of the segment.